A `500` from `/v1/organizations/webhooks`, together with event deliveries that have stopped arriving, can point to an encryption key that Anthropic is unable to use. In the Claude API's organization webhooks beta, a single value encrypted with the default workspace's customer-managed encryption key is enough to make an endpoint depend on that key. Requests and deliveries needing the key then fail for as long as it stays unusable, with `500` as the usual status for requests.